# Three Python modules, one browser-driving class

While building a bot that renews library loans on a website, a developer tries to pull every class name from one module and cannot tell where each belongs.

A custom driver for Claude's browser use tool, meaning the class that operates the browser, draws on three modules of the Anthropic Python SDK, where the browser toolset is in beta. `ToolError` lives in `anthropic.tools`. The base class, the result types, the state type and both context types live in `anthropic.tools.browser`. The input types and the tab entry type live in `anthropic.types.beta`.

```python
from anthropic.tools import ToolError
from anthropic.tools.browser import (
    BetaAbstractBrowserToolset20260801,
    BetaBrowserNavigateResult,
    BetaBrowserState,
    BetaScreenshotResult,
    BetaToolsetCallContext,
    BetaURLContext,
)
from anthropic.types.beta import (
    BetaBrowserLeftClickInput,
    BetaBrowserNavigateInput,
    BetaBrowserScreenshotInput,
    BetaBrowserStateTabEntryParam,
)
```

`BetaBrowserStateTabEntryParam` is the easy one to misplace, because it comes from a different module than `BetaBrowserState`.